**Three numbers to collect when testing classification with Claude**

To assess a classification system built on Claude, record what percentage of its predictions are correct, what one classification costs on average, and its response time at the 95th percentile. Those measurements correspond, in order, to accuracy, cost and speed. An evaluation answer in the Claude Cookbook's retrieval augmented generation (RAG) guide, published July 2, 2024, named these as the three key evaluation metrics.